**I want to see an earlier revision of my Bedrock Managed Agents agent. I assumed versions start at 0, so is `version=0` the original?**

No, 0 is not a valid value. The Get Agent (Amazon Bedrock) endpoint of the Claude API beta, `GET /anthropic/v1/agents/{agent_id}`, accepts an optional `version` query parameter that selects the agent version, and it must be at least 1 when you specify it. The parameter is a number in int32 format.

To ask for version 1:

```
GET /anthropic/v1/agents/{agent_id}?version=1
```

If you leave `version` off entirely, the endpoint returns the most recent version of the agent, so there is no need to look up the latest number first.